Count the remotes in your clone if the code is hosted on GitLab, Bitbucket, or Azure DevOps. With two or more remotes, a new branch has to be pushed by you as part of getting the change ready. After that push, you can type the Claude Code command that opens and reviews the pull request, `/ship`.